**Decision Guide: Does the Kotlin LSP Plugin Fit a Project?**

Three questions help a Claude Code user judge whether the Kotlin LSP plugin from the Claude plugin marketplace suits a given codebase and machine.

**Which files does the project contain?**
The plugin covers two file types. Kotlin source files carry the `.kt` extension, and Kotlin script files carry the `.kts` extension. For both, the plugin's listing claims "IDE-quality code intelligence," comparing it to the help that an integrated development environment provides. A project made of either file type falls within that coverage.

**How is the project built, and what does it target?**
JVM-only Kotlin Gradle projects are the case for which the plugin is optimized. A Kotlin codebase that builds with Gradle and targets the Java Virtual Machine alone matches this description. A project that uses a different build tool, or that targets platforms besides the JVM, lies outside the stated optimization.

**Can the machine run the required CLI?**
The plugin needs the Kotlin LSP CLI, a command-line program installed separately:

```
brew install JetBrains/utils/kotlin-lsp
```

Java 17+ is a requirement for this CLI, so a machine with an older Java version must be brought up to 17 or later first.

**Result.** The closest match is a Gradle-built, JVM-only project with `.kt` or `.kts` files, on a machine that has Java 17 or later and can run the `brew` command above.